**Q: Developers with a restricted model list get a 400 when they pick "Default" through our Claude apps gateway. Fix? And must I repeat it per group?**

Set `enforceAvailableModels: true` in a managed policy in `gateway.yaml`. It constrains the Default picker option to each policy's `availableModels` instead of the built-in default, so no role gets a 400 on Default. Setting it once is enough: put it in the catch-all `match: {}` policy, and a group policy such as `contractors` inherits the key.

```yaml
managed:
  policies:
    - match: { groups: [contractors] }
      cli:
        availableModels: [claude-haiku-4-5]
    - match: {}
      cli:
        availableModels: [claude-opus-4-8, claude-sonnet-4-6, claude-haiku-4-5]
        enforceAvailableModels: true
```

With this configuration, Default for contractors is constrained to `claude-haiku-4-5`, and under the catch-all policy it is constrained to the three listed models.